Local Falcon's Claude marketplace listing names two tools for competitor reports, and they differ only by a final "s":

```
getLocalFalconCompetitorReports
getLocalFalconCompetitorReport
```

Both begin with `get`. This departs from the plugin's trend, location and keyword report tools, where the plural tool begins with `list`, as in `listLocalFalconTrendReports`. Competitor intelligence is among the areas the listing says the plugin covers.